**`posture_evaluation_failed`**

`posture_evaluation_failed` is the `error_code` that the Claude Compliance API endpoint `GET /v1/compliance/organizations/{organization_id}/security_posture` places in `error.details` on a 503 response. It means that the evaluation of the organization's security controls could not be completed. The caller should wait for the time given in the `Retry-After` header and then try again. It is the one error on this endpoint that has an `error_code`. A 504 is a separate case: the evaluation did not finish in time, and the request can be tried again.